**`notice_id` path parameter of Get Review Notice**

`notice_id` is the only path parameter of Get Review Notice, a beta Compliance endpoint of the Claude API. It is a string that holds the ID of the review notice to read, and such an ID has the form `rvn_...`. A review notice is a message from Anthropic to an organization about its review cases or about the whole organization. The value fills the last segment of the path:

```
GET /v1/compliance/review/notices/{notice_id}
```